**The vague short story prompt**

The prompt "write a short story about a character who discovers a hidden talent" is the example of a vague prompt in Claude Academy's Building with the Claude API course. It names a topic and sets no other limits, so Claude could take it in countless directions. The story might run to 200 words or to 2,000. It might feature one character or five, and it could center on any kind of talent discovery.